# Threat model: secrets held in a Claude Tag Bundle

**Asset.** A Claude Tag Bundle stores credentials so that Claude can call outside services from Slack. The Claude Tag API (in beta, offered to Claude Enterprise organizations only) manages them. Its responses never include a secret, but three risks remain.

## Risk 1: too many holders of write access

*Exposure.* The `write:claude_tag` scope makes no distinction by origin. A credential that a colleague added outside the API, for example in claude.ai, can be updated or deleted by any key with that scope. Read-only credentials are the exception.

*Control.* Keep the number of people and systems that hold such a key small.

## Risk 2: a new secret lands on altered settings

*Exposure.* A rotation puts the new secret under whatever hosts and settings the credential has at that moment, a token endpoint included. Someone else might have changed them since you last looked.

*Control.* Fix the sequence of steps:

1. Read the credential and verify those hosts and settings.
2. Send the update with the new secret.
3. Let a few minutes pass, and then revoke the old secret at the service.

## Risk 3: a leak handled on one side only

*Exposure.* Suppose the key for `billing.example.com` appears in a public repository, and a responder deletes the credential from the Bundle and closes the case. Claude's access through that credential stops within about a minute, but the billing service still accepts the key from anyone who copied it.

*Control.* Treat the response as incomplete until both actions are done: the credential is deleted from the Bundle, and the secret is revoked at the service that accepts it.